Two notes from the same afternoon puzzle a trainee at an outpatient clinic. One patient came in for low back pain and left with no diagnosis. Another reported fatigue, and the clinician diagnosed anemia. Should both complaints be coded? According to the `icd10-cm-skill` in Anthropic's Claude for Healthcare plugin, only the first. When a patient came in for a symptom and the visit ends with no established diagnosis, that symptom is the first-listed diagnosis, such as low back pain (M54.5x) or joint pain (M25.5xx). The skill calls this the only time a symptom is coded. A symptom that accompanies a coded diagnosis is part of that diagnosis and is never coded separately. Its examples are headache with a coded neck injury, dizziness with coded vertigo and fatigue with coded anemia.